Someone writing a raw HTTP client for cron-scheduled agents in the Claude Managed Agents beta has to choose a verb for each call. Creating, updating, pausing, unpausing, archiving or manually running a scheduled deployment is always sent as `POST`; these are CreateDeployment, UpdateDeployment, PauseDeployment, UnpauseDeployment, ArchiveDeployment and RunDeployment. Looking at what past trigger attempts did, either as a list or one record at a time, is sent as `GET`, and those two reads are named ListDeploymentRuns and GetDeploymentRun.